On his first day, a contractor tries to start a Claude Code cloud session and gets an error. A colleague remembers that the message used to point at API-key authentication, which sent people off to inspect their keys when the real gap was a missing sign-in.

What the contractor lacks is a claude.ai sign-in. Claude Code 2.1.290, released on October 5, 2026, improved the error shown when a cloud session is started without one: the message named `claude auth login` and /login, and it stopped blaming API-key authentication.

He has two ways to sign in. From the shell he runs:

```
claude auth login
```

Inside Claude Code he can type /login instead. After signing in to claude.ai, he starts the cloud session again. If he still sees the older wording about API keys, `claude --version` shows whether his installation predates 2.1.290.